Which of an agent's tools can be included when measuring a request ahead of time? The builder of a chess coaching agent needs to know, because the agent uses three: a function of her own that evaluates board positions, the advisor tool, and web search for recent tournament games.

Claude's token counting endpoint, `messages/count_tokens`, supports two of the three. Her position evaluator is a client tool, and client tools can be counted. The advisor tool can be counted as well, and it is the only server tool that can. Web search, like any other server tool, makes the counting request return an error.

One limit applies to the advisor tool: the returned count covers only the first sampling call of the executor, so she shouldn't read it as covering anything beyond that call. For requests that include web search, the Messages API response reports the tokens used in its `usage` object.